**Someone on a call said we'd lose live tool-argument streaming the moment we stop calling Anthropic's own API directly. True?**

That's mistaken. The feature is fine-grained tool streaming, which sends a tool's input to your client as it's generated, without server-side buffering or JSON validation. Besides the Claude API, the Messages API provides it for all models on these platforms:

- Microsoft Foundry
- Claude Models on Google Cloud (Google managed)
- Claude Models on Google Cloud (Anthropic managed)
- Claude Platform on AWS
- Amazon Bedrock (bedrock-runtime)
- Amazon Bedrock

Its status is Available on each one. You opt in by setting `eager_input_streaming` to `true` on a user-defined tool in a streaming request, and you should guard the JSON parse because unvalidated input can arrive partial or invalid.